**Q: My sister loves the reading-list widget Claude made for my Android phone. Can I send her a copy or a link?**

No. Custom home screen widgets made with Claude for Android can't be shared, so there's no way to pass yours along. Your sister can ask Claude for her own instead, by describing what she wants in a chat in her Claude app, for example, "Make me a home screen widget that keeps my reading list."

She'll need to meet the same conditions you did. Custom widgets are in beta on the Pro, Max, and Ultra plans, and they need the latest Claude app on Android 12 or later with Android System WebView 140 or later.